**Q: Is `rescue Anthropic::RateLimitError` right for the Claude API Ruby SDK? I copied the pattern from TypeScript's `Anthropic.RateLimitError`.**

That bare name is wrong for Ruby. The Ruby SDK places its exception classes in a dedicated errors namespace, `Anthropic::Errors::*`, so the 429 class is written `Anthropic::Errors::RateLimitError`. The same prefix applies to the others, such as `Anthropic::Errors::NotFoundError` for a 404.

PHP developers using the Claude API face the same detail. The PHP SDK's dedicated namespace is `Anthropic\Core\Exceptions\*`, which makes the 429 class `Anthropic\Core\Exceptions\RateLimitException`. Python (`anthropic.*`) and TypeScript (`Anthropic.*`) expose their classes directly under the top-level name, so that pattern does not carry over to Ruby or PHP.